Every quoted line in a demand letter becomes an assertion the counterparty will test, and a misquoted contract provision is described as the quickest route to losing opposing counsel's trust. So when the exact words of a document, witness, counterparty or their counsel are not available, Claude is instructed to drop the quotation marks, paraphrase, and add a marker like `[verify exact quote — email cite pending]`. Before sending, the reviewer note has to flag every such `[verify exact quote]`. These instructions and this reasoning come from the demand-draft skill in the claude-for-legal litigation-legal plugin.